**Lab exercise: upload in-memory text and count batches per page (Anthropic Go SDK)**

**Part 1: upload a string.** The upload parameter is an `io.Reader`, so text held in memory needs no temporary file. Predict the metadata first. The SDK sends an empty file name when a reader has neither `Filename()` nor `Name()`, and it uses `application/octet-stream` when the reader has no `ContentType()` method. For comparison, a file from `os.Open()` provides `Name()`, and the SDK sends the portion of its path after the final `/`.

To choose the name and type explicitly, pass the reader through `anthropic.File()`, giving it the reader, then the file name, then the content type. Print the `ID` from the returned metadata.

```go
fileMetadata, err := client.Files.Upload(context.TODO(), anthropic.FileUploadParams{
	File: anthropic.File(strings.NewReader(`{"status":"ok"}`), "status.json", "application/json"),
})
if err != nil {
	panic(err)
}
fmt.Println(fileMetadata.ID)
```

**Part 2: report page sizes.** This task needs to see page boundaries, which makes `.List()` the fitting method. One call to `client.Messages.Batches.List()` fetches a single page, with the items in `page.Data` and `.GetNextPage()` available to request the next one. Keep looping until `page` is `nil`, and inspect `err` once the loop ends.

```go
page, err := client.Messages.Batches.List(context.TODO(), anthropic.MessageBatchListParams{
	Limit: anthropic.Int(20),
})
for page != nil {
	fmt.Println("batches on this page:", len(page.Data))
	page, err = page.GetNextPage()
}
if err != nil {
	panic(err.Error())
}
```